HasSubscribeExceededLimit is canvas subscribe fail reason 3 in the Zoom plugin's Windows Video SDK example, and it means there are too many subscriptions. HasSubscribeVideo1080POr720PAndOneShare is reason 5, which the example describes as "Limit reached". Inside the `onVideoCanvasSubscribeFail` callback, the example's switch has a case for reason 3 but none for reason 5.

```cpp
case ZoomVideoSDKSubscribeFailReason_HasSubscribeExceededLimit:
    std::cout << "Subscription limit exceeded" << std::endl;
    break;
```